**Q: I started a Claude Security plugin scan in my Claude Code terminal and a pane popped up above the prompt. What is it, and how do I get rid of it?**

That pane is the plugin's live view of the running scan. When you start a scan in a terminal session, the plugin's mod opens the view in a pane or a band above the prompt. The feature needs Claude Code v2.1.292 or later.

To close it, press `Ctrl+X X` once to shrink the pane to a band, then press it again to hide the band. If you want it back while the scan is still running, enter:

```text
/claude-security-view
```

To turn the view off, open the plugin's settings and change **Live scan view**:

```text
/plugin configure claude-security
```